**Plugin tool locks and Claude Desktop versions before 1.15200.0**

Plugin tool locks went unenforced on Claude Desktop versions older than 1.15200.0 when the policy arrived as an array, because those versions understood only the record form. This mattered from v1.40609.0 (2026-08-27), when Setup window exports and the published bootstrap JSON schema began writing the array. Admins of third-party (3P) deployments needed every desktop past 1.15200.0 before rolling out such an export. The record form remained accepted until October 7, 2026, and an invalid entry afterwards would leave that tool policy unavailable until rewritten. The key concerned was `orgPluginSettings`.